Three moments in a Claude Code session produce an OpenTelemetry record about managed settings: the start of the session, a later change in the managed settings or in the state of the policy helper, and a refusal to start or an ended session whose cause appears in `error.type`. The refusal record is withheld when the session is interactive and its folder hasn't been trusted. All three use the event name `claude_code.managed_settings_resolved`, available in Claude Code v2.1.274 or later.